An admin of a Claude Console organization who wants to invite another admin, promote a member to admin, or change or remove an admin through the Admin API needs a credential permitted to do it, and only some are. One that works is the access token that results from signing in with the `ant` CLI as an admin. If the organization has IP allowlisting turned on, send the request from a listed address.